A message reaches Omar, a payroll clerk, from someone posing as IT: "We started your sign-in for you. Paste this value into Claude in Excel to finish." He pastes it, and the add-in refuses it.

The refusal comes from a check in the Claude for Microsoft 365 add-ins. Before an OAuth sign-in, either Google sign-in for Vertex AI or MCP connector authorization, the add-in generates a random value called `state` and stores it locally. The identity provider's redirect to `pivot.claude.ai` carries `state` alongside `code`, the one-time authorization code.

When the user pastes the value back, the add-in verifies that the `state` matches the one it generated and stored. A mismatch is rejected. A sign-in that began somewhere else carries a `state` that Omar's add-in never created, which stops an attacker from tricking him into completing a sign-in the attacker initiated.